Telling an access problem from a configuration slip, when a browser research analyst built on Vercel's Chat SDK and Claude Managed Agents refuses to start working, comes down to the status code. An organization without Managed Agents access fails on each call from the first onward, because every call carries the `managed-agents-2026-04-01` beta header; switching to an org with access resolves that generic `404 not found`. A leftover `agent_...` placeholder in `.env` produces `400 Invalid agent ID` instead, cured by pasting in the value from `npm run setup` again. Both entries come from the debugging table of the `managed-agents/chat-sdk` quickstart in anthropics/claude-quickstarts.